After upgrading his editor plugin, Lucas gets reports that it fails against some customers' older tool servers. Those servers wait for an opening greeting before doing anything, and a few send questions of their own to the plugin.

This behavior comes from earlier revisions of the Model Context Protocol (MCP). Revisions before 2026-07-28 established a connection-scoped session with an `initialize` handshake and allowed servers to initiate JSON-RPC requests. In revision 2026-07-28, every request carries its own protocol version and client capabilities, and servers do not initiate requests.

To interoperate with those revisions, a client or server detects the counterpart's era and falls back. The detection mechanics are specific to each transport binding, so Lucas implements the stdio mechanics for servers his plugin launches and the Streamable HTTP mechanics for remote ones. MCP's versioning rules include a compatibility matrix for implementors.